While estimating next year's costs for a used-car listing summarizer, a developer notices that its Claude API requests already ask for US-only inference. The product is moving to Claude Models on Google Cloud (Anthropic managed), the Anthropic-operated Claude API billed through Google Cloud Marketplace. He wonders whether to change the location setting and whether the surcharge changes.

The location defaults to `global` and should stay there. US-only inference is requested on each request with this field:

```json
{ "inference_geo": "us" }
```

The option carries the same 1.1x price multiplier as on the Claude API, so that factor stays in his estimate. The multiplier doesn't settle the base rate. He shouldn't assume that first-party per-token prices apply on this platform, and he confirms those separately before applying the 1.1x.